**We run several workers against one self-hosted environment. I figured `Anthropic-Worker-ID` was a required credential for each of them. Is it?**

It isn't required. On the Claude API's beta Poll for Work endpoint (`GET /v1/environments/{environment_id}/work/poll`), `Anthropic-Worker-ID` is an optional string header. It carries a unique identifier for the particular worker making the poll, and its purpose is metrics: it is used to track aggregated work metrics at the environment level in Console.

Authentication is a separate matter. A request to `api.anthropic.com` sends the API key as `Authorization: Bearer $ANTHROPIC_API_KEY`. Also note that the environment worker bundled with Anthropic's SDKs and CLI calls this endpoint automatically, so direct requests aren't needed.